**Flexpa for Claude: question topics and tool names side by side**

Flexpa's connector for Claude lets a person ask about their own health records, and its marketplace listing describes that ability in two ways: as topics a user can ask about, and as a list of 18 tools. The listing gives only the names of the tools, so the pairings below rest on matching names.

**Coverage.** Users can ask about their plans, member IDs, group numbers and plan type. The tool with the matching name is `get_coverage`.

**Claims and costs.** This topic takes in medical and pharmacy claims, what the user paid, and a spending summary. The closest names are `get_claims` and `get_financial_summary`.

**Clinical history.** Eight items fall under this topic: conditions, medications and prescriptions, allergies, immunizations, procedures, visits, care plans and care team. Related tool names are `get_problems`, `get_medications`, `get_allergies`, `get_immunizations`, `get_procedures`, `get_visits` and `get_care_team`. Care plans appear as something to ask about, although no tool carries that name.

**Results and documents.** The names `get_labs` and `get_vitalsigns` point to results, while `get_documents`, `get_document_content` and `find_in_record` point to documents and search.

**Tools without a matching topic.** Three names do not correspond to a single topic: `fhir_read`, `get_patient` and `get_health_summary`.

Counting across the groups gives one, two, seven, five and three tools, for a total of 18. Sixteen of the names begin with `get_`, and the two exceptions are `fhir_read` and `find_in_record`.